An integration that reaches remote Model Context Protocol servers from Claude's Messages API with the value `mcp-client-2025-04-04` is running on a deprecated version of the feature. That feature, the MCP connector, remains in beta on Claude Platform. The beta header listed for it is `mcp-client-2026-11-21`, while the `2025-04-04` identifier belongs to the previous version.